Forty thousand archived museum catalog entries need translating before an exhibition next month, and the developer's script loops through them one live Claude API call at a time. Nobody is waiting on any single translation, which makes this a job for the Batch API. Batch processing on Claude Platform costs 50% less and has no quality cost. What the developer gives up is immediacy: results arrive within 24 hours.

The deciding question is whether the work can wait up to a day. The archive can, so the developer submits those requests through the Batch API and collects the results later. The museum's visitor kiosk, where a person stands waiting for an answer, cannot tolerate that delay and stays on regular requests, where levers such as prompt caching apply.